`client.beta().agents().versions()` in the Anthropic Rust SDK is a beta sub-resource of Managed Agents agents, and it has exactly one method. `list(VersionListParams)` calls `GET /v1/agents/{agent_id}/versions` and returns `Page<BetaManagedAgentsAgent>` when awaited. The items in the page use the same `BetaManagedAgentsAgent` type that `client.beta().agents().retrieve` returns.

```rust
// params is a VersionListParams
client.beta().agents().versions().list(params).await
```